An organization that is out of credits or at a spend limit can see Claude Managed Agents tool calls denied under the `auto` permission policy without the server having reached any determination. In that case the call is not held for approval. The event's top-level `evaluated_permission` is `"deny"`, and `evaluation` carries the reason code `indeterminate`:

```json
{"type": "auto", "evaluated_permission": {"type": "deny", "reason_code": "indeterminate"}}
```

Because `indeterminate` occurs with either `ask` or `deny`, check the outcome together with the code to tell whether the call awaits your answer.